**What should my pre-merge routine be for a 0.x to 1.x `anthropic` upgrade branch? It's a Python service.**

Combine four checks. First, repeat the code searches for old 0.x patterns over everything you upgraded, and make sure that each remaining hit has a reason to stay. Second, compile the upgraded code, which must pass:

```
python -m compileall -q <scope>
```

Replace `<scope>` with the directory or files you changed. Third, run the type checker if the project has one configured, since nearly every missed call site is a type error on the `anthropic` Python SDK 1.x. Fourth, run the test suite if it works without credentials. If 1.x is installed in the environment, you can also confirm the imports and the version with `python -c "import anthropic, httpx2; print(anthropic.__version__)"`.